`ant beta:worker poll` is the `ant` CLI command that long-polls Anthropic's work queue and executes tools for Claude Managed Agents in a self-hosted sandbox. On receiving SIGTERM or SIGINT, it first drains the work that is in flight and then exits cleanly. Either of the two signals produces this same shutdown sequence.